**Making Claude Desktop on 3P pick up a gcloud sign-in**

A user who has run `gcloud auth application-default login` has Application Default Credentials saved on the device, and Claude Desktop on 3P uses them when it is configured with no credentials file path. This applies to Claude Models on Google Cloud (Anthropic managed), the Anthropic-operated Claude API billed through Google Cloud, on app version 19.9903.0 or later. Two settings in the configuration window produce this behavior. The **GCP credentials file path** field stays blank, and **Credential kind** is set to **Cloud vendor profile**.